**`update_tasks(group)` runs once after the history replay (Managed Agents, Python)**

`update_tasks(group)` starts and cancels prompts and tool runs in the Claude Managed Agents reference loop, and during replay it is called once, after the last historical event. `track` records each event:

```python
async with await sessions.events.stream(session.id) as stream:
    ...
    async for event in sessions.events.list(session.id):
        track(event)
    update_tasks(group)
```

Calls that the history shows as closed are therefore neither prompted nor run. The stream is entered before the listing so that no event falls between the two. The pattern uses the beta sessions API and needs Python 3.11+ and `anthropic` 2.19.0+.